Wonda's architecture at Wondr Health places an API gateway in front of the model. The gateway screens every request, handling authentication, rate limiting and participant data filtering before anything reaches Claude. LangGraph handles orchestration, and LangSmith captures full conversation tracing so that every interaction with the AI coach is logged and inspectable. Custom automated evaluators run verbosity checks and content accuracy scoring.